# Worked Example: Building a Basic Skill for Claude

Suppose a team wants Claude to create documents that follow its brand guidelines. That goal suits a skill, which is a folder of instructions, scripts and resources that Claude loads dynamically to do better at a specialized task and to complete it in a repeatable way. Analyzing data with an organization's own workflows and automating personal tasks are other uses of the same mechanism.

A basic skill needs only a folder containing a `SKILL.md` file. The team starts from the template-skill in Anthropic's anthropics/skills repository, whose README shows this layout:

```markdown
---
name: my-skill-name
description: A clear description of what this skill does and when to use it
---

# My Skill Name

[Add your instructions here that Claude will follow when this skill is active]

## Examples
- Example usage 1
- Example usage 2

## Guidelines
- Guideline 1
- Guideline 2
```

The block between the two `---` lines is the YAML frontmatter, and only two fields are required there. First, the team replaces `my-skill-name` with its own `name`, a unique identifier written in lowercase with hyphens standing in for spaces. Second, it writes the `description`, which should state completely what the skill does and when to use it. Here that means saying that the skill applies the company's brand guidelines when documents are being created.

Everything below the frontmatter is markdown. The team fills it with the instructions, examples and guidelines that Claude follows when the skill is active.